**`pg_dump`: two checks before a Kubernetes upgrade**

`pg_dump` needs two checks on the machine that upgrades self-hosted Claude Managed Agents on Kubernetes. First, compare its major version with that of the database server, which is 16 or later; a mismatch can make a restore fail. Second, confirm that it actually connects to the database. For that test, a deployment installed with the defaults has its database password in the Secret named `cma-server-db`.